**Claude Security plugin 0.13.1 in GitHub Actions**

Version 0.13.1 of the Claude Security plugin for Claude Code is selected in GitHub Actions through the `uses` value. Set it on each `claude-security` step in your workflows:

```yaml
uses: anthropics/claude-plugins-official/plugins/claude-security@0fbfda5a91f4adc311daca25acc99132f40f0b6e
```

The plugin's job scans pull requests for vulnerabilities. It needs a GitHub-hosted Linux runner on GitHub.com and Anthropic API access or a third-party provider.